Partial hooks in anthropics/commerce-agents enrich a UI component while its tool call is still streaming. They are synchronous, and they join data from session state only. The shopping role has four in `shopping_agent/enrichment.py`: `partial_products`, `partial_comparison`, `partial_plan`, and `partial_guide`. The merchant role has three in `merchant_agent/enrichment.py`: `partial_metrics`, `partial_digest`, and `partial_change_preview`.